Before a planning meeting, a research manager wants an outside practitioner's opinion on where an AI model fits in early, experimental security work, when an idea needs a quick trial. Trail of Bits offers one in Powered by Claude, the directory of businesses using Claude that Anthropic curates on claude.com. Its listing says: "Claude is ideal for rapid prototyping and exploring security-related ideas." The judgment belongs to Trail of Bits, and the listing ties it to no particular model version, so the manager should quote it as that company's view. Its context is the firm's use of Claude to enhance program analysis for security and vulnerability research in source code.